An event-planning product uses a coordinator agent that hands work to two subagents, one for venues and one for catering. The developer gave the catering agent an IAM role with access to a supplier tool. Run alone, it reaches the tool. Run under the coordinator, it cannot.

This follows from how Claude Managed Agents on Amazon Bedrock (beta) assigns roles. Each agent has an `execution_identity`, the IAM role that its sessions run as. Inside a coordinator's session, however, subagents take the session's role, and the role on their own agent does not apply.

The session's role is the coordinator agent's `execution_identity`, unless the session names another role. The developer therefore gives that role the access that the subagents need, or names a suitable role on the session. For MCP tools from AgentCore Gateway, the gateway's own authorization also controls access.